**`--use-anthropic-git-proxy`**

`--use-anthropic-git-proxy` is a startup flag for the Claude Code self-hosted runner that asks Anthropic to serve git for the runner's sessions. It applies to repositories on github.com and requires Git 2.32 or later on the runner host. The environment variable form is:

```
CLAUDE_RUNNER_USE_GIT_PROXY=1
```

Self-hosted environments, which run Claude Code cloud sessions on runners inside your network, are in public beta on Team and Enterprise plans.